Connecting an advisory firm's tools to Claude takes a few steps when the firm already has an Enterprise license. Someone at the firm opens Cowork, goes to the plugin browser, locates and installs the advisor plugin, and then works through a guided setup in which advisors choose which partner tools to connect. Installing from the marketplace is an alternative route. The name to look for in the plugin browser is "Claude for Financial Advisors".